**Q: Am I right that the cookbook-audit checklist allows a stack trace in a notebook's output only when the notebook is demonstrating error handling?**

Yes. In the cookbook-audit skill from anthropics/claude-cookbooks, the Output Management items allow stack traces only when demonstrating error handling. The same group asks for no verbose debug output, for relevant API responses to be shown, and for pip install logs to be suppressed with `%%capture`.

The neighbouring Code Quality items apply to the code itself. A notebook should have no hardcoded API keys, which detect-secrets checks automatically. Variable names should be meaningful, and comments should explain "why" rather than "what". The code should also follow language best practices and have explanatory text before every block.